**Q: My eval takes ages. Can I rebuild the `/claude-api hillclimb` report mid-run and share it with the team as a preview?**

Hold off until the round's eval runner has exited. While it is still appending results, the row for the variant being tested reflects only the cases that have landed so far, and a partial score can even show a sign that flips when the batch finishes.

The two builders signal this differently. The full viewer, `build-report.mjs`, badges the run as a partial `N/M cases` run. The lite builder, `build-report-lite.mjs`, adds no badge and just shows a lower case count. A partial report from either one shouldn't be published, badge or no badge.